**Approval before an app tool runs**

App tool approval is the prompt that Claude shows a user before running a tool registered in an MCP App's view (the app's rendered UI). Claude skips the prompt only when a choice that the user saved, such as **Always allow**, already applies to the call. The prompt can offer **Always allow**, and choosing it lets Claude run that tool on later calls without asking. A user who declines stops the call: the tool doesn't run, and Claude receives an error result reporting this.